A data analyst at a wholesale distributor is cataloguing the tools in Claude's link to the company CRM. He has already noted those named "fetch" and "find," and wants to know which names remain, especially those for searching.

The link is the Close MCP server, which connects Close CRM to Claude via the Model Context Protocol (MCP). Its Claude marketplace listing shows four tools with "search" in the name:

- `activity_search`
- `lead_search`
- `perform_search`
- `paginate_search`

Two of these are named for a kind of Close data, activities and leads. Three more entries complete the list: `org_info`, `org_users` and `mcp.read`. The last is written with a dot rather than an underscore. Together, these seven are the entries in the Close tool list that begin with neither `fetch_` nor `find_`.